At a whiteboard, Lena sketches how an AI application will talk to her event-ticketing service. Some arrows need an answer, some are mere announcements, and one points backwards because the service sometimes needs more input halfway through a job. She is unsure who may say what.

The Model Context Protocol (MCP), which is built on JSON-RPC 2.0, has a form for each arrow. In the ordinary exchange, the MCP client sends a request and the MCP server responds to it. A message that needs no reply can go as a notification; for instance, a server can use one to tell a client that opted in that its tools have changed.

For the backwards arrow, a server asks the client for input through the Multi Round-Trip Requests pattern. Elicitation, which gathers information or a confirmation from the user, is delivered that way.